Twice this quarter, a startup's engineers have all been stopped by `Credit balance is too low` in Claude Code, and both times one experimental project had burned through the money. Rafael, who handles billing, now checks the balance by hand each morning.

The Console offers better tools for an organization that runs on prepaid credits. To get the team working again, Rafael adds credits at platform.claude.com/settings/billing. On the same page he can consider enabling auto-reload, so that the balance refills before it hits zero. For the runaway project, he sets per-workspace spend caps in the Console, which prevent a single project from draining the organization's balance. Auto-reload addresses the empty balance, and the workspace caps address the single heavy spender.